A research lab manager, Ingrid, budgets her interns' work week by week. To imitate a weekly allowance in Claude Enterprise, she has been rewriting each intern's monthly cap every Monday.

A weekly cap can be set directly. The Claude API's beta Set Spend Limit method, `POST /v1/organizations/spend_limits`, has an optional `period` body parameter that accepts `"daily"`, `"weekly"` or `"monthly"`. For a $50.00 weekly cap on one member of an organization billed in USD, Ingrid sends:

```json
{
  "amount": "5000",
  "scope": {
    "type": "user",
    "user_id": "user_01WxYzAbCdEfGhJkMnPqRsTu"
  },
  "period": "weekly"
}
```

Each period resolves independently, so an intern's monthly cap still applies alongside the weekly one. Claude Console organizations don't have this choice of period: their `organization` and `workspace` limits are monthly.